Spending caps in Claude Enterprise attach to groups, so groups have to be defined first. Rules for sharing customizations likewise depend on what members can already reach. Dependencies like these put a Claude Enterprise rollout in a fixed order, where an earlier choice sets the scope of the later ones. The order runs through five named decisions: first Structure & Identity, then Access, then Governance, then Spend, and finally Visibility.